**Q: Our gateway routes to several Claude models. How do I find out programmatically which reasoning modes each one takes?**

Read `capabilities.thinking.types` from the Models API, which lists the values a model accepts. You configure Claude's reasoning through the `thinking` field of the request, and the effect of each value depends on the model that receives it, so a gateway should choose the setting per model.

Two differences show up quickly. On some models, thinking stays off until you set `thinking`. And a model that has only extended thinking, which is deprecated, rejects the adaptive kind with a 400 `invalid_request_error`:

```text
adaptive thinking is not supported on this model
```

For that error, move to a model that has adaptive thinking, or use extended thinking until you do.